In terminals that support a progress bar, Claude Code lets you hide it through the setting `terminalProgressBarEnabled`. The tab title has its own control. If you use `/rename` or `--name` and want the terminal tab title left alone, the key that prevents the change is `terminalTitleFromRename`. You can write either one in `~/.claude/settings.json`, `.claude/settings.json`, `.claude/settings.local.json` or the managed settings an organization deploys.